The "Fillable fields" workflow in FORMS.md, part of the research-agent demo's pdf skill in anthropics/claude-agent-sdk-demos, applies to PDFs that have fillable form fields. It has four stages. Claude extracts information about the fields into a JSON file, converts the PDF's pages to PNG images and analyzes them to determine what each field is for, writes a `field_values.json` file holding the values to enter, and runs a script that creates the filled-in PDF. The scripts involved are `extract_form_field_info.py`, `convert_pdf_to_images.py` and `fill_fillable_fields.py`.